The `src/core` directory in the Anthropic TypeScript SDK repository (`anthropics/anthropic-sdk-typescript`) holds public modules that implement non-resource-specific SDK functionality. "Non-resource-specific" means that the code in these modules is not tied to any single API resource. Two properties define the directory's contents: the modules are public, and their functionality is general to the SDK instead of belonging to one resource.